Organizations on Claude's Team or Enterprise plans that want to animate charts, text, shapes, or images have a generally available tool for the job. That tool is Claude Motion, which was in beta until Anthropic announced in the Claude changelog that the beta stage was over. Team and Enterprise are the two plans that the announcement names for the release.